**Where to look: five questions about Claude API rate limits**

*When does our traffic peak, and how much room is left?* Use the **Usage** page of the Claude Console (`platform.claude.com/spending/api-usage`). It offers token and request charts plus two separate rate limit charts. The rate limit charts help you see headroom, spot peak use, decide which limits to request and learn how to improve caching rates.

*Are long responses pushing us toward the output limit?* Open the **Rate Limit - Output Tokens** chart on the **Usage** page. For a given rate limit, such as one model's, it shows the hourly maximum output tokens per minute and your current output tokens per minute rate limit.

*Can a script read or change our limits?* The Rate Limits API returns the current rate limits of the organization and its workspaces. It can also set workspace rate limits.

*Which token limit is tightest for this request right now?* Read `anthropic-ratelimit-tokens-limit`, `anthropic-ratelimit-tokens-remaining` and `anthropic-ratelimit-tokens-reset` on the API response. These headers follow the most restrictive limit currently in effect. After a workspace exceeds its per-minute token limit, they contain that workspace limit's values. Where no workspace limit applies, they report total tokens remaining, counting input and output together. The remaining figure is rounded to the nearest thousand, and the reset time uses RFC 3339 format.

*Which workspace did a request count against?* Check the `anthropic-workspace-id` response header. Its value is the ID of the workspace to which your API key or access token resolved.